The Claude Mythos 5 price list, in dollars per million tokens (MTok), covers regular tokens and prompt caching:

| Item | Price / MTok |
| :---- | :---- |
| Input | $10 |
| Output | $50 |
| 5-minute cache write | $12.50 |
| 1-hour cache write | $20 |
| Cache read | $1 |

These rates belong to Claude Mythos 5, which only verified organizations can use. Cache read prices in particular differ between Claude models.